**Admin question: under what conditions does Claude Code use only our gateway sign-in and no other credential on the machine?**

A session relies on the gateway sign-in alone when all three of these hold:

- It's started from a terminal or IDE.
- The machine's managed settings set `forceLoginMethod` to `"gateway"`, or set `forceLoginGatewayUrl`.
- No cloud provider is selected through a variable such as `CLAUDE_CODE_USE_BEDROCK` or `CLAUDE_CODE_USE_VERTEX`.

For example, in `managed-settings.json`:

```json
{
  "forceLoginMethod": "gateway"
}
```

Version matters too. The behavior needs Claude Code v2.1.261 or later, and a machine that sets only `forceLoginGatewayUrl` needs v2.1.265 or later.